A volunteer maintains the website of a community choir and has set aside a spot on the rehearsal page where the Zoom meeting should appear. He has created the client object but isn't sure how to tell it where to draw itself or which settings to pass.

The example in the "Custom Meeting UI (Web)" guide of the partner-built Zoom plugin (anthropics/knowledge-work-plugins) initializes the Meeting SDK Component View client like this, before calling `client.join`:

```javascript
await client.init({
  zoomAppRoot: document.getElementById('meetingSDKElement'),
  language: 'en-US',
  patchJsMedia: true,
  leaveOnPageUnload: true,
});
```

`zoomAppRoot` receives the page element with the id `meetingSDKElement`, which satisfies the guide's instruction to initialize with a real DOM container. The example also sets `language` to `'en-US'` and sets both `patchJsMedia` and `leaveOnPageUnload` to `true`. Because the call is awaited, joining only follows once initialization has finished.